Mateo is debugging an MCP server for a bike-rental company. Some failures seem to reach the model, which reacts to them, while others show up only in the application hosting the connection. He wants to know why the two kinds of failure travel differently.

MCP has two error channels, as the mcp-builder skill's SDK v2 guide in the anthropics/skills repository explains. Tool errors are ordinary tool results marked `isError: true`, and the model reads them. Protocol errors are JSON-RPC error responses; the client application handles them, and the model never sees them.

The difference decides who a message is written for. When Mateo's booking tool hits a problem the model could work around, the message belongs in a tool error, with text saying how to recover. Anything sent as a protocol error ends up with the client application only.